# Porting note: taking a Python prototype to another SDK language

A prototype for Claude Models on Google Cloud (Anthropic managed) states its project and workspace in code, using the beta Python client:

```python
from anthropic import AnthropicGoogleCloud

client = AnthropicGoogleCloud(
    project="my-project-id",
    workspace_id="wrkspc_01AbCdEf23GhIj",
)

message = client.messages.create(
    model="claude-opus-5-6",
    max_tokens=1024,
    messages=[{"role": "user", "content": "Hello, Claude"}],
)
```

The call targets Claude Opus 5.6. A team with a zero data retention (ZDR) arrangement checks that the arrangement applies to that model before calling it, in any language.

The two arguments are spelled differently elsewhere:

| Language | Project | Workspace |
| --- | --- | --- |
| TypeScript, PHP | `project` | `workspaceId` |
| Go | `Project` | `WorkspaceID` |
| Java | `.project()` | `.workspaceId()` |
| Rust | `.project()` | `.workspace_id()` |
| C# | `GoogleCloudClientOptions.Project` | `GoogleCloudClientOptions.WorkspaceId` |

Leaving an argument out of the port has uneven results. For the project, the client tries `ANTHROPIC_GOOGLE_CLOUD_PROJECT`, then `GOOGLE_CLOUD_PROJECT`, then whatever project Application Default Credentials reports, if that credential type carries one. The workspace has a shorter chain: when `ANTHROPIC_GOOGLE_CLOUD_WORKSPACE_ID` is unset too, the client raises an error unless the base URL is set. Organization-level, user profile and `/v1/compliance/` routes are exempt, but a Messages call like the one above is not.

If the port also moves to a Sonnet or Haiku model, change the `model` string. Claude Sonnet 5.6, 5.5, 5 and 4.6 are `claude-sonnet-5-6`, `claude-sonnet-5-5`, `claude-sonnet-5` and `claude-sonnet-4-6`. Claude Haiku 5.5 is `claude-haiku-5-5`, and Claude Haiku 4.5 is `claude-haiku-4-5-20251001`.